# Worked example: adding Claude Code's Shift+Enter binding to Zed by hand

Priya uses Claude Code in Zed and runs `/terminal-setup`. The reply begins:

```text
Your Zed keymap isn't a readable list of keybindings, so it was left unchanged.
```

**Step 1: interpret the line.** Claude Code was able to read her `keymap.json` but couldn't parse it as an array of keybinding blocks. Her file contains `//` comments, but those aren't the culprit, because the parser tolerates both comments and trailing commas. Nothing has been written to the file.

**Step 2: repair the file.** At the path named in the message, Priya finds that the top-level value is a single object. She wraps it in square brackets so that it becomes an array. A syntax error would produce the same message and would need fixing at this point.

**Step 3: install the binding.** She can now run `/terminal-setup` again, or paste in the block that the message supplied. Pasted by hand, it sits in the top-level array:

```json
[
  // existing keybinding blocks stay here, separated by commas
  { "context": "Terminal", "bindings": { "shift-enter": ["terminal::SendText", "\u001b\r"] } }
]
```

**A colleague's different outcome.** Marco ran the command on a Claude Code version before v2.1.247. Those versions couldn't parse a Zed keymap that had `//` comments or trailing commas. The command overwrote his entire file with only its own binding and reported that the binding was installed. His way back is the `.bak` backup file, from which he can restore the keymap that was replaced.